**Is Anthropic a registered qualified invoice issuer in Japan?**

*I handle accounts payable for a company in Tokyo. Before I approve a vendor that charges consumption tax, I check whether it is registered to issue qualified invoices. What is Anthropic's status?*

Anthropic has completed registration in Japan as a qualified invoice issuing business. This matters for your company because the registration allows corporate customers to claim input tax credits for the Japanese consumption tax (JCT), which Anthropic levies at 10% on services provided to Japanese customers from April 1, 2026. The benefit is for corporate customers. Individual customers cannot receive input tax credits. Anthropic's registration number is T7700150134388.